**Q: I was skimming Anthropic's road trip planner quickstart and it looks like there's more than one agent involved. Am I reading that right, and who does what?**

You are reading it correctly. The road trip planner in `anthropics/claude-quickstarts`, built on Claude Managed Agents, uses two agents. The first is the planner. It calls the National Park Service API and the Windy API, authenticating with vendor keys that it never holds; those keys are stored as credentials in a vault.

Once the planner has a draft itinerary, it hands that draft to a second agent for a quick critique. That second agent is an Opus reviewer, and it runs as a thread of the session. The planner's `multiagent` roster is what names the reviewer.